**`/plugin` uninstall changes in Claude Code 2.1.326**

`/plugin` is a Claude Code slash command whose uninstall, remove and switch questions became lists in version 2.1.326. The user answers with the arrow keys and Enter, or presses Esc to cancel, and `y`, `n` and `u` no longer answer them. Plugin uninstall also started deleting the files extracted from the plugin's MCP bundles (`.mcpb`, `.dxt`), unless another plugin uses the same bundle.